**Q: I have a thread ID from a beta session and want that thread's events as a list rather than a stream. Which Go call does that?**

Use `client.Beta.Sessions.Threads.Events.List`. In the Anthropic Go SDK (anthropic-sdk-go), this beta method accepts a context, the thread ID, and an `anthropic.BetaSessionThreadEventListParams` value. It calls `GET /v1/sessions/{session_id}/threads/{thread_id}/events`.

```go
func threadEvents(ctx context.Context, threadID string, params anthropic.BetaSessionThreadEventListParams) (*pagination.PageCursor[anthropic.BetaManagedAgentsSessionEventUnion], error) {
	return client.Beta.Sessions.Threads.Events.List(ctx, threadID, params)
}
```

In this example, `client` is your SDK client. The result is a cursor-paginated page of `anthropic.BetaManagedAgentsSessionEventUnion` values. That element type is the same one returned by the session-level method `client.Beta.Sessions.Events.List`, so code that handles those events can accept results from either call.